At a large retailer, Omar wants only the twelve people on the merchandising team to try Claude's browser extension for a month. His first plan is an email asking everyone else not to install it, which he doubts will hold.

He probably has a better tool already. Most Enterprise organizations have Chrome extension management in place, and those existing controls can limit which employees can install Claude in Chrome during a pilot phase. Claude in Chrome is the extension that allows Claude to read, click, and navigate websites on a user's behalf.

The **Enable for your team** toggle in Organization settings > Claude in Chrome enables or disables the extension for the entire organization. Omar therefore keeps it on and uses the company's Chrome management tools, such as the Google Workspace admin console or MDM, to control who can install it.